Suppose the stream-and-send shell loop for Anthropic's `ant` CLI returns to the prompt while the agent's task is unfinished. One explanation is a tool call awaiting approval: the Claude Managed Agents session (beta) went idle with `stop_reason.type` set to `requires_action`, and the loop breaks on the first `session.status_idle` it reads, just as it does on `session.status_terminated`. An idle event therefore does not always mean completion. To allow or deny the waiting call from an interactive terminal, run `ant beta:sessions connect` with the session ID.